After playing with the fictional demos, a backend developer at a furniture retailer wants an assistant wired to her company's real catalog, and she would like help setting up the project instead of copying example code by hand.

The commerce-builder plugin for Claude Code does this. It scaffolds a commerce agent on the packages in the `anthropics/commerce-agents` repository against a developer's own systems, and it can also review an agent that already exists. The repository has to be cloned first, because the plugin reads it as the reference.

```bash
git clone https://github.com/anthropics/commerce-agents.git && cd commerce-agents
claude plugin marketplace add anthropics/commerce-agents
claude plugin install commerce-builder@claude-commerce-agents
claude
```

The `marketplace add` line registers the repository as a plugin marketplace, the `install` line adds the plugin from it, and `claude` opens the session where she uses it.